# Worked example: can our administrators delete this role?

An administrator of a Claude Enterprise organization notices an RBAC (role-based access control) Role named "Project Editor" and wants to know whether it can be removed. The Claude API's List RBAC Roles endpoint, available only to Claude Enterprise organizations, provides the answer.

She lists the roles with curl, including the optional `anthropic-version` header:

```bash
curl https://api.anthropic.com/v1/organizations/rbac_roles \
    -H 'anthropic-version: 2026-10-21' \
    -H "Authorization: Bearer $ANTHROPIC_API_KEY"
```

The role appears in the response's `data` array:

```json
{
  "id": "rbac_role_016J8xVtKpDq3Wy9ZmN2hR4s",
  "created_at": "2024-10-30T23:58:27.427722Z",
  "display_name": "Project Editor",
  "source": {
    "type": "built_in"
  },
  "type": "rbac_role",
  "updated_at": "2024-10-30T23:58:27.427722Z"
}
```

The deciding field is `source`, which tells built-in roles apart from custom ones. Here `source.type` is `built_in`, meaning that Anthropic provisions the role. Her answer is no: the organization's administrators cannot delete a built-in role, and they cannot change it either.

Had the field read `{"type": "custom"}`, the answer would be yes, because administrators are able to change and delete custom roles.

A third outcome is possible in the future. The set of `source.type` values may grow, so she could one day see a role that is neither `built_in` nor `custom`. The absence of `built_in` would not be evidence that such a role is custom, and she should not conclude from it that administrators can edit the role. Only an explicit `custom` value supports that conclusion.